When Claude's tool-calling message and its tool results are missing from the next request, check whether your loop body changed the runner's messages on that iteration. The beta tool runner in the Claude SDKs, which normally records both, appends nothing from a turn you have edited. You then have to supply both pieces for the turn to be kept, and ensure the conversation stays valid. This handover is known as taking over message history.